**Memory tool for learning user preferences**

The memory tool, available through the Claude API, stores an agent's notes in persistent external storage that outlasts a single session. That makes it the primitive worth trying first for an agent that should learn a user's preferences across sessions. Two warnings come with this use. Keep an eye on your policy for PII (personally identifiable information) and sensitive data, and watch for preferences that turn stale when the user changes their mind. Verify the fit on your own agent, since this is a hypothesis and not a fixed answer.